**Q: New to MCP here. Why would a long list of tools be a problem? More tools sounds better to me.**

The MCP Progressive Disclosure Working Group targets three problems that long, flat lists of Model Context Protocol primitives (Tools, Resources, Prompts, Tasks) can cause:

1. **Context overload.** Once the list is loaded into a language model's context, it can overwhelm the model, which leads to confusion and poor selection.
2. **Inefficient operations.** A long list uses up many tokens, so processing costs more and responses take longer.
3. **Poor developer experience.** With no tools for organizing them, primitives become harder to manage and maintain.

The first two affect what happens at run time, while the third affects the people who build and look after the primitives.